The `COMPOSE_FILE` variable lists the Docker Compose files for a self-hosted Claude Managed Agents stack that uses extra ones. The list has to be complete: the base `docker-compose.yml`, any `docker-compose.override.yml`, and each additional file. Export it in the terminal where you run Compose commands. This example names the base file and one extra file, separated by a colon:

```bash
export COMPOSE_FILE=docker-compose.yml:docker-compose.egress.yml
```